**What a successful tool result on a memory file means**

A successful tool call against a memory file in a Claude Managed Agents self-hosted sandbox (beta) confirms the local change only. It does not promise that a store attached with `access: "read_write"` will receive the change. The worker, which syncs the sandbox with the store, decides that later. If the same memory also changed in the store since the previous sync, an edited file is overwritten with the store's version, a deleted file is restored from it, and the agent's work is lost.